In a measured latency search on a Claude API workload, the cost limit per task applies to whole configurations, where a configuration is one combination of model, effort and thinking. The limit is read with the noise in mind: a cost per task that sits within the noise of the limit counts as being within it. The condition "no more than today's cost" gets the same reading, so a cost within the noise of today's satisfies it.